**Approving the Microsoft 365 connector's permissions from a browser**

An Entra administrator can approve the delegated permissions of Claude's Microsoft 365 connector for the entire organization by opening a Microsoft link, with no Claude sign-in involved. Two visits are needed, one per app. The `client_id` is `07c030f6-5743-41b7-ba00-0a6e85f37c17` for M365 MCP Server for Claude and `08ad6f98-a4f8-4635-bb8d-f1a3044760f0` for M365 MCP Client for Claude. Put the organization's tenant ID and one of those app IDs into this `adminconsent` address:

```
https://login.microsoftonline.com/{your-tenant-id}/adminconsent?client_id=<appId>
```

A consent prompt appears on each visit.